**We run Claude's browser use tool unattended. Can we switch off the automatic scanning for injected instructions?**

You can opt out by contacting support at https://support.claude.com/en/. The scanning comes from prompt injection classifiers, which check what the browser returns to the `browser_toolset_20260801` toolset, such as page text or screenshots, and steer the model to verify that a flagged instruction came from you. This protection isn't ideal for every use case, and workflows without a human in the loop are one example.

Even with the classifiers running, the other precautions remain important. These include running the browser in a dedicated container or virtual machine, restricting hosts to a domain allowlist, treating page content as untrusted, and refusing URL schemes other than `http` and `https`.